**A removed plugin may linger in an ongoing Claude Tag session**

Taking a plugin off a Bundle doesn't guarantee that a session in progress loses it, since a session that keeps running might retain the plugin. Additions don't reach that session either. The revised list is used by sessions that begin afterward. This timing applies to Update Bundle Plugins in the Claude Tag API, a beta feature available only to Claude Enterprise organizations.